Diego is drawing an org-chart view of his team's agents and needs to tell the ones that work alone from the ones that coordinate others. So far he has been guessing from their names. The agent object in Claude Managed Agents answers this in `multiagent`, its multiagent orchestration configuration, returned by the beta endpoint `POST /v1/agents` (header `anthropic-beta: managed-agents-2026-04-01`).

A null value means the agent is single-threaded. Otherwise the field takes one of two shapes: `type: "coordinator"`, a coordinator topology with a concrete agent roster, or `type: "multiagent_20261001"`, a configuration with three members that are each enabled or disabled on their own. With the response parsed into a Python dictionary named `agent`:

```python
m = agent["multiagent"]
kind = "single-threaded" if m is None else m["type"]
```